An invoice-processing vendor deploys the same product on several clouds and keeps one shared setting for the model name. While upgrading to Claude Fable 5.2, the developer wonders whether a single string works everywhere.

It nearly does. The model ID is `claude-fable-5-2` on every platform except Amazon Bedrock, which covers the Claude API, Claude Platform on AWS, Google Cloud and Microsoft Foundry. Amazon Bedrock expects an inference profile ID instead, such as `global.anthropic.claude-fable-5-2`. That ID goes to the `bedrock-runtime` endpoint, the only Amazon Bedrock endpoint that serves Claude Fable 5.2.

A small Python branch in the vendor's configuration handles the difference, where `platform` is the app's own setting:

```python
if platform == "bedrock":
    model = "global.anthropic.claude-fable-5-2"
else:
    model = "claude-fable-5-2"
```

The Bedrock deployment needs two checks, then: the identifier it sends and the endpoint it calls.